**Exercise: accepted or rejected?**

Each string below is proposed for the `blocked_domains` list of a `web_fetch` entry in Claude Managed Agents (beta header `managed-agents-2026-04-01`). That list names hosts the tool cannot reach, and `allowed_domains` follows the same rules. Decide whether the API accepts each string.

1. `Example.com/`
2. `*.example.com`
3. `https://example.com`
4. `example.com:443`
5. `example.com/*`
6. `gov.uk`
7. `127.1`
8. `printer.local`
9. `-shop.example.com`
10. `www.example.com`
11. A domain name written in non-ASCII letters

**Answers**

1. Accepted. A single trailing `/` is ignored, and hostname comparison disregards case.
2. Rejected, because wildcards are not allowed. Plain `example.com` already matches the host and all its subdomains.
3. Rejected for its scheme. Write `example.com`.
4. Rejected for its port, with the same fix.
5. Rejected, since a `web_fetch` domain cannot carry a path.
6. Rejected as a registry suffix, like `co.uk` or the bare top-level domain `com`. A single label such as `intranet` fails as well. An entry must be a registrable domain name or a subdomain of one.
7. Rejected. Numeric shorthand is an IP address, and IPv4, IPv6 and bracketed forms are refused too.
8. Rejected. So are `localhost` and hosts ending in `.localhost`, `.internal`, `.localdomain` or `.invalid`.
9. Rejected, as no label may start or end with a hyphen. Credentials and whitespace are also refused.
10. Accepted, but narrower than it looks. `www.` is a regular subdomain, so `example.com` stays unblocked, just as `docs.example.com` would cover neither `example.com` nor `api.example.com`. The bare domain covers both the `www.` and bare forms.
11. Rejected. Only ASCII letters, digits, hyphens, underscores and dots are permitted, so use the `xn--` (Punycode) form.